**"Explain your ask simply and clearly"**

"Explain your ask simply and clearly" is one of the principles for writing a prompt for Claude, Anthropic's AI model. The ask is the thing the user wants Claude to do. Under this principle, the prompt states that request in simple, clear terms. A request such as "Summarize this article in five bullet points" follows it, since the task is plain from a single reading.